Map stitching in a drone-survey app sometimes completes a second after the app has sent Claude its "still processing" note. To deliver the map quickly, the developer appends it as another `user` message directly beneath the first.

That shortcut doesn't work with async tools on the Claude Messages API, the feature that lets an application answer a call with `status: "running"` and send the outcome later. Two results for one call need a response from Claude between them. The API merges consecutive `user` messages, so the extra message doesn't separate the running result from the finished map.

The app should store a result that becomes ready while a request is in flight, let that request's response come back, add the response to `messages`, and then send the stored `tool_result` block, with the original `tool_use_id`, in the `user` message that follows.